Two projects that both call Claude may have different sets of cost levers open to them, because Claude features are not equally available everywhere. One project might run on Bedrock and another on the first-party Anthropic API; Vertex, Foundry, Claude Platform on AWS and Claude Models on Google Cloud (Anthropic managed) are the other possibilities. Knowing where the code sends its requests narrows the list of levers worth considering, so identifying the target platform belongs to the scoping work in Step 0 of `/claude-api cost-optimize`.